The legal-clinic plugin's `status` skill, in Anthropic's anthropics/claude-for-legal repository, explains its own purpose in terms of volume. According to the skill, law school clinics generate enormous numbers of status updates, addressed to clients, professors, co-counsel and courts. It describes the situation as "Same case, same facts, completely different documents," and it sets out to take the case notes and produce the right summary for the right reader.